Matching a company name to an icon in the `simple-icons` npm package takes up to two passes in S&P Global's funding-digest skill. The first pass checks exports with keys beginning `si` for a case-insensitive exact match on `title`. If that fails, the name loses a trailing AI, Inc., Corp. or Ltd., and the search repeats when the name changed:

```javascript
const stripped = companyName.replace(/\s*(AI|Inc\.?|Corp\.?|Ltd\.?)$/i, '').trim();
```

With no match after both passes, the result is null. In the anthropics/financial-services repository, the function doing this lookup is `findSimpleIcon`.